**Q: Insider filings only cover SEC registrants, so I assume a private company can still turn up some other way in the Archil EDGAR demo. True?**

True on both counts. Insider filings cover only SEC registrants, but a private company can still appear in the Form D data with its officers and directors. In this anthropics/claude-quickstarts demo, `seed.py` loads the SEC's Form D data sets, which cover private offerings since 2008, including the officers and directors of the private companies raising money. According to the demo's README, the analyst agent says what the data cannot show.

`seed.py` loads one more quarterly series the same way, the SEC's Financial Statement Data Sets. Those hold every number in every 10-K and 10-Q since 2009, at about 640 MB a quarter.